`settings.read: refused to the engine` is a line in the Claude Code debug log that concerns mods with a `settings.read` hook, the hook that runs when settings are read. It records that Claude Code's own request for settings was refused. As a result, Claude Code threw away what every mod's `settings.read` hook returned, so no hook's value applies, including yours. The settings' own values, meaning the ones merged from the settings sources before any hook answered, remain in force.